Backing out a fix that Claude Code's PR Steward agent pushed to your GitHub pull request means reverting its commits, so you first need to know which commits those are. Where you look depends on whether you muted the agent's comments. With comments muted, search the pull request's commit list for the fix. Otherwise, the commits to revert are identified, along with a description of the change, in the progress comment that follows the push.